**`PreToolUse` hook for Bash in Claude Code**

A `PreToolUse` entry under `hooks` runs a command before a tool call, and that command can block the call. With `"matcher": "Bash"`, it fires ahead of every Bash tool call. In a team's committed `.claude/settings.json`, the hook below points at `.claude/hooks/block-rm.sh`, a script kept in the repository itself. The path starts with `${CLAUDE_PROJECT_DIR}` wrapped in escaped quotes.

```json
{
  "hooks": {
    "PreToolUse": [
      {
        "matcher": "Bash",
        "hooks": [
          {
            "type": "command",
            "command": "\"${CLAUDE_PROJECT_DIR}\"/.claude/hooks/block-rm.sh"
          }
        ]
      }
    ]
  }
}
```